# Troubleshooting secret values on the self-hosted Agent Proxy

These entries apply to Claude Code's self-hosted Agent Proxy when a claude.ai credential is a secret reference (`secret:<id>`) to an entry in the proxy's YAML secrets file.

**The proxy doesn't start after you edited the secrets file.** A secrets file that doesn't parse stops the proxy from starting. Fix the YAML and start it again.

**A new entry seems to be ignored.** The file is read at start and at no other time, so restart the proxy.

**Requests fail with HTTP 502.** The proxy answers 502 for each request whose value is unreadable, empty, or contains control characters. Check the value as the proxy's account, and look at its size rather than printing it.

**A bearer token gets 401 from the API.** Look for a missing prefix. Apart from removing trailing newlines, the proxy sends what you stored, so the value must be the whole header value, such as `Bearer ` followed by the token. Also check the **Allowed websites** field.

**A private key credential doesn't work.** For OAuth 2.0 client credentials and JWT bearer, the stored value is the unencrypted key's PEM text encoded as base64 without line breaks, not the raw PEM. Produce it with `base64 -w0 <key-file>` on Linux or `base64 -i <key-file>` on macOS, then test it as the proxy's account:

```bash
base64 -d <file> | openssl pkey -noout -passin pass:
```

Confirm the key type too. Both credential types take RSA keys of 2048 to 4096 bits in PKCS #1 or PKCS #8 form. Client credentials additionally take EC keys on P-256, P-384 or P-521 in SEC 1 or PKCS #8 form.